The **Sealed Safety Data storage** selection in an Enterprise Frontier Safeguards workspace (beta, Claude Platform on AWS) determines where Anthropic sends prompts, responses and model reasoning encrypted in Anthropic's format. To see whether the selection is in effect, send test requests with no sensitive data and look for new objects under `slab/` or `safeguards-data/slab/` in that bucket. The evidence fails in one case: another workspace already sends data there. Then ask your Anthropic account team before any real traffic.